On Microsoft Foundry, an Anthropic-operated platform, Claude Opus 4.5 (`claude-opus-4-5-20251101`) was given a retirement date that depends on each Azure subscription's request history. Anthropic's deprecation notice of November 23, 2026 set February 22, 2027 for subscriptions that sent requests to the model before January 22, 2027. Every other subscription was assigned January 22, 2027, the date that also applied on the Claude API. Once the relevant date passes, the model is retired for that subscription and requests to it fail.